**Which account or project holds an External Storage bucket?**

For a bucket registered as External Storage, the Claude Compliance API feed (`GET /v1/compliance/activities`) identifies the owner differently on each cloud. The owning AWS account is given in `account_id`, within a config of type `"aws"`. The Google Cloud project holding the bucket is given in `project_number`, within a config of type `"gcp"`. Both shapes also supply `bucket_name` and `region`. These values are found in the `provider_config` field of the `org_external_storage_created` activity.